A platform engineer named Tomás has inherited a dozen agents at a logistics company. He has looked at individual tool settings, but he also wants the baseline recorded for the toolset as a whole.

That baseline appears in the `anthropic_beta_agents` data source of the Anthropic Terraform provider, a public beta provider for managing an Anthropic organization and its Claude Managed Agents resources as code. Alongside the per-tool entries under `configs`, the toolset named `agent_toolset_20260401` has a default configuration at `items.tools.agent_toolset_20260401.default_config`.

It exposes two read-only attributes:

- `enabled`, a Boolean
- `permission_policy`, the permission policy for tool execution

These are the same two attributes that the `write` tool's own configuration has. Tomás declares the data source, then looks under each agent's `tools` list for the toolset's `default_config`.

```hcl
data "anthropic_beta_agents" "inherited" {}
```